# The Claude Tunnels API: Status and Core Endpoints

The Tunnels API is the group of Claude API endpoints whose paths begin with `/v1/tunnels`. Anthropic offers it as a research preview, and two conditions come with that status. Every request needs the `anthropic-beta: mcp-tunnels-2026-06-22` header, where `anthropic-beta` is the header that carries beta names. The API may also change without a deprecation period.

These endpoints supersede an earlier set, the Admin API endpoints at `/v1/organizations/tunnels`. The earlier endpoints have not been removed: they remain available during a migration window.

Three endpoints read or archive tunnels. List Tunnels is a `GET` request to the collection path, `/v1/tunnels`. Get Tunnel is a `GET` request that adds the tunnel's identifier, `/v1/tunnels/{tunnel_id}`. Archive Tunnel uses `POST` and appends an action to that path, `/v1/tunnels/{tunnel_id}/archive`.

Two further endpoints deal with a tunnel's token, and both use `POST`. Reveal Tunnel Token is found at `/v1/tunnels/{tunnel_id}/reveal_token`, and Rotate Tunnel Token at `/v1/tunnels/{tunnel_id}/rotate_token`. The preview header is required on these two just as it is on the list, get and archive calls.

The method, path and beta header for rotating a token look like this, with `{tunnel_id}` standing for the tunnel's identifier:

```http
POST /v1/tunnels/{tunnel_id}/rotate_token
anthropic-beta: mcp-tunnels-2026-06-22
```